**The API's save warning and its two exceptions**

The save warning is sent by the Claude API when context editing (beta) and the memory tool are both enabled and the context nears the clearing threshold. It tells Claude to store important information before it is cleared, adding to the memory tool's own instruction to save progress while working. Claude Opus 5.6 and Claude Sonnet 5.6 are exceptions: the API doesn't send it to them, so developers need to test whether Claude saves what it needs in time.